**Q: Which port does the Fusion connection in Claude for Manufacturing use? Mine isn't on the usual one.**

The Fusion MCP Server uses port 27182 unless you have changed it. Since yours is different, set `FUSION_MCP_PORT`. The plugin's setup row for Autodesk Fusion words it this way: "If you changed the port from 27182, set `FUSION_MCP_PORT`".

Users who left the port at 27182 are not asked to set that value. The Fusion MCP Server is the local server you enable in the Fusion desktop app under *Preferences → General → API*. Whichever port it uses, it runs on your machine and needs Fusion open with a document.